**Seeing an edit before it is made**

An IT administrator at a small manufacturer has moved the nightly exports to a new folder. He needs the plant's stored setup to point there, and he wants to check exactly what will be altered before anything is written.

The Claude for Manufacturing plugin handles this as a reconfigure of the config profile, the Markdown block headed `## Plant context`. The onboarding skill's contract, `config-profile.md`, tells Claude to do three things: show the current value and the proposed value side by side, change only what the user confirms, and update `Configured`.

```markdown
- **Configured:** 2026-09-08
- **Export folder:** Shared Documents/Plant Exports
```

Here the existing `Export folder` value appears next to the new path. If the administrator confirms it, that line changes and the `Configured` date is updated. Anything he does not confirm keeps its value, in keeping with the rule that a reconfigure never wipes unrelated configuration.